**When we hit our monthly spend cap I want to page finance, not back off like a normal 429. Can Java, PHP, or Ruby tell those apart?**

On the Messages API they can. A spend-cap 429 from the Claude API adds the error code `enforced_spend_limit_reached`, and that code has its own class:

- Java: `com.anthropic.models.EnforcedSpendLimitReachedException`
- PHP: `Anthropic\EnforcedSpendLimitReachedException`
- Ruby: `Anthropic::EnforcedSpendLimitReachedError`

These sit outside the usual homes for errors (`com.anthropic.errors`, `Anthropic\Core\Exceptions`, `Anthropic::Errors`). Put the handler ahead of `RateLimitException` (Java, PHP) or `RateLimitError` (Ruby), since the rate-limit class also catches its subclass.

```php
} catch (\Anthropic\EnforcedSpendLimitReachedException $e) {
    // notify finance
} catch (\Anthropic\Core\Exceptions\RateLimitException $e) {
    // back off
}
```

Other APIs that return this 429, such as Claude Managed Agents, don't add the code.